A dropped connection, a rate limit and any other API error each get their own handler when streaming from the Claude API in Python. Put the whole `with client.messages.stream(...) as stream:` block, including the loop that reads it, inside `try`. Handle the lost connection first with `anthropic.APIConnectionError`, the rate limit next with `anthropic.RateLimitError`, and remaining API errors last with `anthropic.APIStatusError as e`, where `e.status_code` gives the code.

```python
try:
    with client.messages.stream(
        model="claude-opus-5-6",
        max_tokens=64000,
        messages=[{"role": "user", "content": "Hello"}]
    ) as stream:
        for text in stream.text_stream:
            print(text, end="", flush=True)
except anthropic.APIConnectionError:
    print("\nThe connection dropped; retry.")
except anthropic.RateLimitError:
    print("\nRate limit hit; wait, then retry.")
except anthropic.APIStatusError as e:
    print(f"\nRequest failed with status {e.status_code}")
```